A Zoom Cobrowse SDK session typically begins with two setup steps, according to the cobrowse-sdk skill in the Zoom plugin for Claude. The SDK is first initialized on both the customer page and the agent page. After that, JWT tokens are generated, and these tokens are role-specific, meaning that they correspond to the customer role or the agent role. In the typical flow that the skill lists, both steps come before the customer starts a session.